**The `multiagent` block under type `multiagent_20261001`**

Three switches become available in the `multiagent` block of a Claude Managed Agents agent (beta) once its `type` is `"multiagent_20261001"`. Each one is enabled or disabled separately:

- `workflows` turns on dynamic workflows, programs the agent writes to run many agents. It defaults to enabled.
- `subagents` turns on delegation, both to agents you list and to agents the agent defines itself. It defaults to enabled.
- `advisor` turns on an advisor model that the agent consults for guidance. It defaults to disabled.

Amazon Bedrock accepts only the `coordinator` type in this block, so `multiagent_20261001` and advisor models aren't available there.